**Checking or changing the tags on a project**

When a script needs to know how a particular project is tagged, or needs to change that tagging, it works with the path /v1/organizations/apps/projects/{claude_project_id}/tags. A GET reads and a POST modifies. The Anthropic Python SDK exposes these as the beta methods `tags.retrieve(claude_project_id)` and `tags.update(claude_project_id, **params)` under `client.beta.organization.apps.projects`. Either call hands back a `BetaProjectTags` object.

```python
project_tags = client.beta.organization.apps.projects.tags
before = project_tags.retrieve(claude_project_id)
after = project_tags.update(claude_project_id, **params)
```